The backend of a wedding-planning assistant has just two outcomes for each Claude reply: "continue" and "done". Anything that can't be continued gets shown to the couple as finished, including replies that were waiting on a vendor lookup.

Under Resumable Messages, in beta on the Claude API, every response includes `stop_details`. When it holds no `available` token, the next step depends on `stop_reason`, so "done" needs to become several branches:

| `stop_reason` | Handling |
| --- | --- |
| `end_turn` | The turn ends. |
| `tool_use` | Add `content` to the turn's `assistant` message and handle client tools. |
| `refusal` | Don't run the tool calls. |
| `schema_enforcement_failed` | Discard the response, and don't run its tool calls. |
| `model_context_window_exceeded` | Treat as a response with no token. |
| `max_tokens`, `server_timeout`, `pause_turn` | `stop_details.resumption` has another type, such as `unavailable`. |